Message handlers that an iOS app registered before navigating its webview are taken out again when teardown comes. Removal happens after the other six steps, which cover configuration, user scripts, handler registration, presenting the campaign URL, callback processing and navigation routing. It closes the sequence called the iOS WKWebView lifecycle, described in the virtual-agent skill of the Zoom plugin for Claude.